Rejection of the `web_search` and `web_fetch` tool definitions by a model gateway has a broad effect on a self-hosted Claude Managed Agents server with web tools enabled. For agents that use the default toolset, every turn fails, and that includes turns in which the agent has nothing to search for. To avoid this, get confirmation from the gateway's owner, before enabling web tools, that the gateway forwards both definitions unchanged to a provider that runs them.